**Q: I heard Anthropic added a way to clear out old Claude Desktop sessions automatically. When did that happen, and who controls it?**

Anthropic's changelog announced it on Sep 10, 2026, under the title "Auto-delete idle sessions in Claude Desktop on third-party (3P)." Claude Desktop on third-party (3P) is the version of the desktop app that sends model inference through a provider the organization configures. Control sits with admins, who can choose how many days idle sessions stay on people's devices before those sessions are deleted. The changelog filed the entry under the IT and admins department, and the feature covers chat, Cowork and Code sessions.